# Decision Guide: Fall Back or Reject When an MCP Peer Lacks an Extension

Model Context Protocol (MCP) extensions are optional, so a client and a server may not support the same ones. This guide covers the case in which your side supports an extension and the other side does not.

**First, establish what the peer supports.** On protocol version `2026-07-28` and later, a client learns this from the server's `server/discover` response, at `result.capabilities.extensions`:

```json
"capabilities": {
  "tools": {},
  "extensions": {
    "io.modelcontextprotocol/ui": {}
  }
}
```

The example response that carries this block also includes `resultType`, `supportedVersions`, `ttlMs`, `cacheScope` and `_meta["io.modelcontextprotocol/serverInfo"]`. Do not read `{}` as a refusal. The value under an identifier is the settings object, whose schema each extension specifies for itself, and an empty one indicates no settings. The server above supports `io.modelcontextprotocol/ui`.

**Then ask whether the extension is mandatory.** The responsibility for handling the mismatch, known as graceful degradation, lies with the supporting side.

| Situation | Action | Example |
| - | - | - |
| The extension is not mandatory | Fall back to core protocol behavior | A server with UI-enhanced tools should still return meaningful text content to clients without the UI extension |
| The extension is mandatory | Reject the request with an appropriate error, if not falling back | A server that requires a specific authentication extension can reject connections from clients that lack it |

**If you are the extension's author,** record the expected fallback behavior in the extension itself. Documenting it is good practice and tells implementers which of these responses to build.